Six configuration files sit in the repository of a travel-itinerary builder, one per hosting option, each naming the Claude models whose replies can come back declined. A reviewer notices that the files have different lengths and flags a copy-paste bug.

Different lengths are correct. Those declined replies are classifier refusals: HTTP 200 responses from the Messages API with `stop_reason` set to `refusal`, produced when a safety check on the request or response declines it. The number of models listed for them depends on the platform:

| Platform | Models listed |
| --- | --- |
| Claude Models on Google Cloud (Anthropic managed or Google managed) | 12 |
| Microsoft Foundry (hosted on Anthropic) | 12 |
| Amazon Bedrock (bedrock-runtime) | 11 |
| Claude Platform on AWS | 9 |
| Amazon Bedrock | 8 |
| Microsoft Foundry (hosted on Azure) | 5 |

The reviewer can use these counts as a quick check on each file, then compare the model names one by one.